**Why can't I find `client.organization.analytics.projects` in the Anthropic TypeScript SDK? I need analytics for projects in the chat app.**

Project analytics sit two levels deeper, under `apps` and then `chat`. The full method is `client.organization.analytics.apps.chat.projects.list`, and it takes a params object.

```ts
const projects = await client.organization.analytics.apps.chat.projects.list({ ...params });
```

The nesting in the SDK mirrors the URL: the call sends GET /v1/organizations/analytics/apps/chat/projects. What comes back is an `AnalyticsProjectActivitiesPageCursor`. If you're writing type annotations, note that the type name says "Project" and leaves out "Apps" and "Chat", even though both words appear in the method path.